The operations director of a hotel group wants every property to work from the same approved instructions, but staff have begun building their own reusable add-ons for Claude, each slightly different. She asks Dmitri in IT whether he can switch that ability off in Claude Desktop.

He can, with `skillCreationEnabled`, a boolean managed configuration key described as "Allow user-created skills". Claude Desktop v1.25927.0 (2026-08-04) added it. For MDM deployment by plist or registry, Dmitri uses the key name as it stands. For a local configuration file or bootstrap remote configuration, he writes it as `workspace.skillCreationEnabled`:

```json
{
  "workspace": {
    "skillCreationEnabled": false
  }
}
```

The value `false` disallows user-created skills, and `true` allows them. Dmitri first checks that the hotels' computers run v1.25927.0 or later, since the key first shipped in that release.